Sites that involve financial, legal, medical, or other types of sensitive information were ones Anthropic recommended avoiding when letting Claude work in the browser. Testers were told to begin on sites they trusted and to stay mindful at all times of what data Claude could see, and the Help Center held a detailed safety guide. These recommendations appeared in the August 25, 2025 post announcing the Claude in Chrome pilot.